**Q: My notes say Claude's mid-conversation system messages are "ZDR: yes, HIPAA: yes, no caveats." Did I copy that down right?**

Almost, but "no caveats" is wrong for one of the two. Mid-conversation system messages, which are `role: "system"` entries appended to `messages` in a Messages API request, are eligible on both counts. The HIPAA status is simply Eligible. The zero data retention (ZDR) status is also Eligible, with the qualifier that restrictions apply to Covered Models. A corrected note would read: "HIPAA: eligible. ZDR: eligible, restricted for Covered Models." Both statuses apply to `/v1/messages` requests that carry system-role messages.